Every quarter, Daniel, a security engineer at a documentation software company, reviews the vault where his team keeps the secret credentials customers supply to pay for their own Claude usage. Encrypting them and replacing them on schedule takes real time, and he wants to stop holding them.

With linked billing on the Claude Platform (in beta since November 17, 2026), customers link their Claude Platform organization to the third-party platform, and usage is billed directly to that organization. No API key changes hands. For customers who link, Daniel's company has no customer keys to store, encrypt or rotate, and the customers' API keys never leave their own organization. The link takes the place of the shared key as the way charges reach the customer.